A team building a legal-drafting web app lets law firms pay for their own Claude usage. After a firm approves, the browser returns to the app's callback URL, and the developer wonders whether any request hitting that URL can be trusted.

Linked billing, part of the Claude Platform OAuth beta, calls for two checks when `auth.claude.com` redirects the browser to your redirect URI. First, `state` must equal the value that your back end stored before the approval, which shows that the same browser returned. Second, `iss` must be `https://identity.anthropic.com/users`, which shows that Claude sent the callback. When either value is absent or different, stop. In Python, with the callback's query in `params`:

```python
import secrets

if not secrets.compare_digest(params.get("state", "").encode(), state.encode()):
    raise ValueError("state does not match")
if params.get("iss") != "https://identity.anthropic.com/users":
    raise ValueError("iss does not match")
```